Spending on a warehouse-inventory vendor's coding agent needs to fall by more than half, and the two-person team has no time to redesign it. The agent runs on Claude Opus 5.5 at its default setting.

Effort is the lever that fits, since it trades intelligence for cost within a single model. The default for Claude Opus 5.5 is `medium`, and the change to test is `low`.

Anthropic's internal benchmark of 134 repository coding tasks, run on Claude Managed Agents from October 21 to 23, 2026, shows the size of the trade. At `low`, Claude Opus 5.5 cost 62% less (95% interval 59% to 64%), or $1.84 USD per attempt against $4.78 USD. It passed 9.1 percentage points fewer attempts (5.0 to 13.3), 63.0% against 72.1%. This comparison was added after the runs, and the costs exclude session runtime.